**Bare `python3`, `node`, `ruby` in a Managed Agents cloud sandbox: which versions answer?**

The default ones. In a cloud sandbox for Claude Managed Agents (beta), each plain command maps to one version, and several more are installed next to it:

| Command | Runs | Also installed |
| --- | --- | --- |
| `python3` | Python 3.11 | 3.10, 3.12, 3.13 |
| `node` | Node.js 22 | 24 |
| `ruby` | Ruby 3.3 | 3.1, 3.2 |

The default is not always the newest release present. Ruby 3.3 is the highest Ruby installed, but Python 3.12 and 3.13 and Node.js 24 are newer than what `python3` and `node` run. These versions apply to `cloud` environments only; a self-hosted sandbox has whatever your worker provides.